Mei is building a dashboard for a logistics firm, with two buttons beside each container of agent knowledge: one labelled "Remove" and one labelled "Shelve". Her first draft wires both buttons to the same call.

In the Anthropic TypeScript SDK, these containers are memory stores, a beta resource, and deleting and archiving are two separate methods. `client.beta.memoryStores.delete(memoryStoreID, { ...params })` issues DELETE /v1/memory_stores/{memory_store_id} and resolves to a `BetaManagedAgentsDeletedMemoryStore`. `client.beta.memoryStores.archive(memoryStoreID, { ...params })` issues POST /v1/memory_stores/{memory_store_id}/archive and resolves to the `BetaManagedAgentsMemoryStore` itself.

```ts
// "Remove" button
const deleted = await client.beta.memoryStores.delete(memoryStoreID, { ...params });
// "Shelve" button
const archived = await client.beta.memoryStores.archive(memoryStoreID, { ...params });
```

Because the return types differ, Mei's two click handlers need separate code for their results.